**Which type a listing of memories returns in Rust**

Listing the memories of a memory store with the Anthropic Rust SDK produces a `Page` of `BetaManagedAgentsMemoryListItem` values, not `BetaManagedAgentsMemory` values. That second type comes back only from creating, retrieving or updating a memory. The listing request is `GET /v1/memory_stores/{memory_store_id}/memories`, and the beta method that sends it is `list`, which accepts `MemoryListParams` and lives on `client.beta().memory_stores().memories()`.

```rust
// query is a MemoryListParams
client
    .beta()
    .memory_stores()
    .memories()
    .list(query)
    .await
```